The pyvar-regulatory skill, part of the Pyvar Regulatory plugin, runs pyvar's 30 regulatory-capital functions. Its Claude marketplace listing spells out what those functions cover: Basel III/IV ratios and the output floor, ICAAP/SREP Pillar 2, FRTB, MiFID II, EMIR/SFTR, AIFMD/UCITS/Solvency II, and CRR2 buffers. This description is more detailed than the plugin's headline, adding SFTR, AIFMD and UCITS to the regulatory areas named there.